Which comes first when a locksmith dispatch app attaches to its agent: reading what already happened, or listening for what happens next? The developer guessed the former, and a job request that landed in between went unanswered.

With Claude Managed Agents, the live event stream is opened first and the history is listed afterwards, so nothing can slip through the gap. Anthropic's Python reference loop (Python 3.11+, `anthropic` 2.19.0+) follows four steps inside its reconnect loop, using `sessions = AsyncAnthropic(max_retries=10).beta.sessions`:

```python
async with await sessions.events.stream(session.id) as stream:
    if (await sessions.retrieve(session.id)).status == "terminated":
        break
    async for event in sessions.events.list(session.id):
        track(event)
    async for event in stream:
        track(event)
```

It opens the stream, quits if the session's status is `"terminated"`, replays the history, and then reads live events. `track` updates call state and skips event IDs already seen. The `user.message` must be sent before the loop starts, because the full loop exits immediately when the last turn in the history is over.